**Worked example: one chat on Auto in unified Claude**

Priya works at an Enterprise plan organization that has enabled the beta model router for her role. In the new unified Claude experience, Auto now sits in her model picker as her default.

**She opens a new chat and types "Hi there."** Claude reads the message to pick a model and effort level from Haiku 5.5, Sonnet 5.5, and Opus 5.5, a set that isn't configurable and may change. A greeting contains no task, so a chat like this usually starts on Sonnet 5.5.

**She attaches a spreadsheet and asks for a detailed analysis.** Because the first message was only a greeting, Auto examines this one too; it continues this way up to the third message. A Claude model reads up to 2,000 characters of the text plus the type of the attached file. Complex tasks tend toward larger models and simple ones toward smaller models. Had Auto been unable to match a task, it would have used Priya's default model.

**She keeps working.** The chat stays on the model Auto picked, which preserves the prompt cache. Priya can switch to any other model she has access to, and the chat's model then changes.

**She deletes the chat.** Some records outlast it. Anthropic holds each routing request, with account and tool details, and its answer for 28 days regardless of deletion or a shorter organizational retention period, and longer in certain cases such as a legal hold. The router classification, saved both with the chat and in Anthropic's usage records, remains in those usage records.